Four measures help an author improve a slash command that is distributed through a marketplace: which arguments are used most, how often the command fails, how long it takes on average, and how satisfied users say they are. Collecting them should preserve privacy, which means gathering no personally identifiable information, keeping only aggregate statistics and honoring a user's choice to opt out. These usage-analytics suggestions for Claude Code commands appear in `marketplace-considerations.md`, a reference of the command-development skill within the plugin-dev plugin in anthropics/claude-plugins-official.